**Q: What exactly does the reminder for slow commands ask Claude Opus 5.6 to do differently?**

The text, sent as a system message after a slow command, reads:

```text
One of your commands was slow. From now on, make slow commands finish sooner. Still run every test and check you normally would, just as often, including the slow ones. Split slow commands, such as test suites, into parts that don't depend on each other and run them at the same time in one tool call. When you write a script to check or measure something, make it finish in about a minute, unless you need a longer run to get a reliable answer. Don't save time in a way that could overload the computer, damage the user's project, or make the results less reliable. Before deleting something you didn't create, look at what it contains, and ask first if it holds anything the user didn't mention. Still ask for authorization when you normally would, and keep working if the user asked you to.
```

Speed comes from running independent pieces together and from short scripts. No test gets dropped, and the limits on deletion, authorization and reliability remain in force.